Oskar maintains a workstation setup script that gets rerun often. He has wrapped the Claude Code plugin step in a home-made check, fearing that a second install would fail and stop the script.

The shell command already tolerates repeats:

```shell
claude plugin install <name>@<marketplace>
```

For a plugin already installed at the target scope, it prints `Plugin "<name>@<marketplace>" is already installed (scope: user)` and exits 0, so the script carries on. Rerunning also repairs one problem: if the plugin's cache directory is missing, the same command re-downloads it. A check that skips the command would skip that repair too.

The in-session `/plugin install` words things differently. For a plugin installed at user scope or by managed settings, it refuses with `Plugin '<name>@<marketplace>' is already installed globally`.